**Worked example: a sound for Claude Code in the VS Code terminal on macOS**

Priya runs Claude Code in the VS Code integrated terminal on a Mac. She hands Claude a long refactoring task, moves to her browser, and returns much later to find it waiting at a permission prompt. Claude Code does fire a notification event in that situation, when Claude pauses for permission or finishes a task and she appears to be away. Her terminal, like Warp, simply receives no desktop notification for it.

Her first option is a Notification hook, which plays a sound or runs a custom command whenever Claude needs attention and works in any terminal. She adds this to `~/.claude/settings.json` to play a macOS system sound:

```json
{
  "hooks": {
    "Notification": [
      {
        "hooks": [{ "type": "command", "command": "afplay /System/Library/Sounds/Glass.aiff" }]
      }
    ]
  }
}
```

Her second option is the terminal bell. This entry in the same file makes Claude Code send the bell character no matter which terminal or profile is in use:

```json
{
  "preferredNotifChannel": "terminal_bell"
}
```

The two options do not exclude each other, because a hook runs alongside the built-in notification instead of taking its place. Priya keeps the hook, so the Glass sound now tells her when to return from other work during a long task.

Her colleague, who uses Apple Terminal, picks the bell setting. He needs one more step before he can hear it: turning on **Audible bell** under **Settings > Profiles > Advanced**.